**Can I skip the workspace selection screen in `ant auth login`?**

Yes. Pass the workspace's ID, and Anthropic's `ant` CLI selects it directly without showing the workspace picker:

```bash
ant auth login --workspace-id wrkspc_01...
```

Without the flag, you choose a workspace in the browser the first time you sign in under a profile (the name under which the CLI stores a sign-in). If you belong to more than one Claude Console organization, you select the organization first.

Either way, the issued token is scoped to the selected workspace. The CLI can see only the resources that belong to that workspace, so check the ID before you sign in.